**Q: The Claude API says my request has too many JSON values. What exactly counts as a value? Do keys count?**

Keys don't count. The Messages API (`POST /v1/messages`) returns HTTP 400 with `request_json_values_limit_exceeded` when the request body holds more JSON values than the limit. Each string, number, boolean, null, array and object counts, at any depth of nesting. Object keys are excluded.

Take this `messages` array:

```json
[{"role": "user", "content": "Hello, Claude"}]
```

It holds four values: one array, one object and two strings. The keys `role` and `content` add nothing. Containers count along with their contents, so nesting raises the total. The fix is to send a request with fewer values.